# Code review: a GitHub Actions workflow that publishes to the MCP Registry

**Under review:** a workflow that publishes a Model Context Protocol (MCP) server to the MCP Registry, which is in preview. It fetches the `mcp-publisher` command-line tool from the `releases/latest` URL, extracts it immediately, and logs in with a personal access token (PAT) held as a plain repository secret. Three changes are requested.

**1. Pin the tool.** `releases/latest` is mutable. Declare the release on the job, and change the value only when you intend to upgrade to a particular tag:

```yaml
    env:
      MCP_PUBLISHER_VERSION: v1.8.1
```

**2. Verify, then extract.** Install cosign with `sigstore/cosign-installer@6f9f17788090df1f26f669e9d70d6ae9567deba6` (the commit SHA for v4.1.2). Download the archive's Sigstore bundle too, and run the check ahead of `tar`. Here `$archive` holds the downloaded archive's file name:

```bash
cosign verify-blob \
  --bundle "$archive.sigstore.json" \
  --certificate-identity "https://github.com/modelcontextprotocol/registry/.github/workflows/release.yml@refs/tags/${MCP_PUBLISHER_VERSION}" \
  --certificate-oidc-issuer "https://token.actions.githubusercontent.com" \
  "$archive"
tar xzf "$archive" mcp-publisher
```

**3. Move the token.** The login step itself is correct, and `contents: read` is the only permission it needs:

```yaml
      - name: Authenticate to MCP Registry
        run: ./mcp-publisher login github --token ${{ secrets.MCP_GITHUB_TOKEN }}
```

The problem is where the value lives. `MCP_GITHUB_TOKEN` belongs in a protected GitHub Environment limited to the default branch / release tags. Add a line such as `environment: mcp-registry-publish` to the job and take the secret from there. OIDC authentication is the recommended method and is worth considering instead of a PAT.